**Q: Claude Code Desktop left its iOS simulators running because I had Device Hub open. I assume they go away once I close Device Hub?**

A: Only under two conditions. Device Hub, which manages simulator devices on Xcode 27, must have been the only one running, without Apple's Simulator app, and Claude Code Desktop must still be open. In that case the devices shut down after Device Hub quits. If Apple's Simulator app was running, or you quit Claude Code Desktop before Device Hub quits, Claude Code Desktop doesn't shut them down.

The iOS Simulator pane is in public beta on macOS for Pro, Max, Ultra, Team, and Enterprise plans, apart from third-party providers and Enterprise organizations with a HIPAA configuration enabled.